A person using Claude for iOS or Claude for Android will not see the inline charts and diagrams that Claude can generate, because they don't render in those apps. Seeing them requires Claude on the web or the Claude desktop app, where every Claude user has access in chat as well as in Cowork. The feature with this platform boundary is custom visuals, which is still in beta.